Systematic is the third of four levels in the example maturity model that Anthropic's code modernization playbook sets out. Dedicated teams at this level follow standardized processes with clear metrics. Their "living inventories" track technical debt scores and modernization readiness. The playbook also describes AI tools that continuously analyze legacy code at this stage, documenting business rules and suggesting refactoring.